**How a turn runs in the commerce-agents reference agents**

The GitHub repository anthropics/commerce-agents contains reference agents for two roles, a shopping agent and a merchant agent. Both are built around a single loop in which one model owns the whole conversation. The design has no router, no classifier and no hand-off.

A turn is a call to `ShoppingAgent.stream_turn` or `MerchantAgent.stream_turn`, each defined in its runtime's `orchestrator.py`. The model begins by reading the cached prompt. It then calls tools in rounds, and the calls that belong to one round run concurrently. The turn closes with text plus presentation calls.

Tool calls are carried out by the executor for the role: `ShoppingToolExecutor` in `shopping_agent/executor.py` or `MerchantToolExecutor` in `merchant_agent/executor.py`. Both sit over `BaseToolExecutor` in `commerce_common/execution.py`. The agents can be reached by three paths, namely the Messages API runtime, the Agent SDK toolset and the MCP server, and all three call the same `execute` method. That method never raises.

The loop has a limit. Once `max_tool_iterations` rounds have run, the runtime forces a round without tools. The setting is found in `commerce_common/config.py`.

A deployment's own systems are reached through one abstract class per role, which the deployment implements: `StorefrontBackend` for a shopping agent and `MerchantBackend` for a merchant agent. Nothing else reaches those systems. Data coming back is also handled uniformly, since everything a backend returns is fenced before the model reads it.